"Confirm Integration Surface" is the first check in the Web Component View runbook of the Zoom plugin for Claude, found in Anthropic's knowledge-work-plugins repository. It asks the developer to confirm that the integration is a Meeting SDK embed path for Web Component View and does not rely only on a REST `join_url`. The same check adds that wrapper platforms, which it lists as Web, React Native and Electron, require extra runtime and bridge checks.